On Kubernetes, a self-hosted Claude Managed Agents sandbox performs startup checks that use `nc`, so a custom image there has to ship an `nc` with IPv6 support and the `-z` and `-w` flags. On Kubernetes or elsewhere, the worker's `grep` tool needs a search program, which is ripgrep. The rest of the package list for your own sandbox image is Git at version 2.38 or newer, `curl`, and `jq`.